Mariana runs a small software company whose product is built on Claude, and each of her customers is represented by a user profile in the Claude API. Her support team has been emailing customers long hand-written directions on how to get to Anthropic's verification site, and she would rather send each person one link.

The Claude API's beta user profiles API has an endpoint for this, called Create Action URL. Given a user profile, it creates a link that sends that profile's end customer to the Verification Portal. Her backend calls `POST /v1/user_profiles/{user_profile_id}/action_urls` with the customer's profile ID (`uprof_...`) and the body `{"action": {"type": "enroll_end_user"}}`. The response carries a `url`, which her team passes to the customer, and an `expires_at` timestamp. The endpoint belongs to the beta part of the Claude API.